# Troubleshooting: An MCP Extension Does Not Take Effect

**Applies to:** Model Context Protocol (MCP), specification version 2026-07-28.

**Symptoms.** A server is meant to show an inline chart through MCP Apps, or to run a long operation through Tasks, and the behavior is not available.

**Background.** MCP Apps is the extension for interactive UI elements (charts, forms, video players) rendered inline within conversations. Tasks is the extension for asynchronous execution of long-running operations, with polling, mid-flight input and durable handles. Neither belongs to the core protocol. Extensions add modular, specialized or experimental functionality on top of it, and they are always opt-in.

**Check 1: Do both sides support the extension?** Explicit support is required from the client (the connector within the host application) and from the server (the service providing context and capabilities). Support on one side alone is not enough.

**Check 2: Does the server declare it?** Extension support is negotiated through capabilities, and a server declares its capabilities in its `server/discover` result. Look for the extension there.

**Check 3: Does the client declare it on this request?** Clients declare capabilities on each request. The base protocol uses the JSON-RPC message format with stateless, self-contained requests and per-request capability negotiation. Inspect the specific request that is affected instead of relying on what an earlier request declared.

**Resolution.** Add the missing declaration if that side implements the extension. If either the client or the server has no support for it, the extension cannot be used between them.